**Q: I'm new here. I assumed the Code Reviewer agent in PR Review Toolkit is the one that hunts for missing tests and bad error handling. Have I got that right?**

That's a mix-up of roles. In the PR Review Toolkit plugin from the Claude plugin marketplace, Code Reviewer validates compliance with project guidelines. Its focus is whether the code in a pull request follows the guidelines of the project. The tasks you mention are assigned to other agents in the same six-agent suite: PR Test Analyzer identifies gaps in test coverage, and Silent Failure Hunter detects hidden error handling issues and inadequate logging. Checking against project guidelines is what Code Reviewer contributes.